Claude's search index for past chats is rebuilt after a personal account migrates to a Team or Enterprise organization. The rebuild happens the first time Claude searches your past chats in the new organization, so early searches might not find everything. If chats still appear to be missing, sign out, sign back in, and run the search again.